A platform engineer notices that some rows in her per-employee usage export, broken out by product, show a call count but no product name, and she suspects her parser. The export comes from `GET /v1/organizations/analytics/user_usage_report`, the legacy per-user token usage report available on Claude Enterprise plans with a `read:analytics` API key.

The `requests` field is the number of API requests in a row's scope, but sandbox and code-execution events are counted differently. For those events, `requests` counts execution spans, not HTTP requests, and the rows surface with `product: null`. Her parser is therefore reading them correctly, and she should not treat those counts as HTTP traffic. The field itself can also be null, so her code needs to handle a missing number. For new work, the replacement endpoint is `GET /v1/organizations/analytics/usage` in the Usage and Cost Analytics API.